**Q: I'd like to build something country-specific for our Arfiti company, maybe a payroll calculation. Can the Claude plugin help me design that myself?**

Yes, the Arfiti plugin includes a command for it, `/author-country-plugin`. The plugin's listing in the Claude marketplace describes it as a way to design your own country plugin, and it names two kinds: a payroll calculator or a VAT (value-added tax) declaration. The plugin you design works with your Arfiti company through the same connector that the Arfiti plugin itself uses, which connects to `mcp.arfiti.com`. A payroll calculator like the one you have in mind is one of the two named options.